In the Binder Gauntlet skill (GitHub repository anthropics/life-sciences), the developability checks set a default expression host for designed miniprotein binders. E. coli cytoplasmic expression is assumed when a design meets three conditions: it contains no cysteine (Cys-free), it has no required glycosylation, and it is under 15 kDa. This is a default assumption, and Claude is told to note anything about the design that argues otherwise.